**Q: Which key services work with Anthropic's CMEK? Any cost on the cloud side?**

Three are supported: AWS KMS, Google Cloud KMS, and Azure Key Vault. With customer-managed encryption keys (CMEK), your key is hosted in one of those services, and Anthropic calls it there to wrap (encrypt) and unwrap the data keys that protect your stored data. The key never leaves that service. As for cost, your cloud provider might charge you for the key, so check its pricing for the service you pick.